An operations analyst at a property management firm wants a chat message with three clickable choices that look different from each other, and she needs to know what her code gets back after a click. In the Zoom Team Chat chatbot example from the Zoom plugin (`anthropics/knowledge-work-plugins`), each button is an object with three fields: `text`, `value` and `style`. The demo uses the styles `Primary`, `Default` and `Danger`.

```javascript
await sendMessageWithButtons(toJid, accountId, {
  title: 'Demo Buttons',
  message: 'Click a button below:',
  buttons: [
    { text: 'Option A', value: 'option_a', style: 'Primary' },
    { text: 'Option B', value: 'option_b', style: 'Default' },
    { text: 'Cancel', value: 'cancel', style: 'Danger' }
  ]
});
```

The click handler receives the button's `value` as `actionItem.value`. Pressing "Option A" therefore delivers `option_a`, and her handler's cases have to match those values, not the labels. If `style` is omitted, the example's `sendMessageWithButtons` uses `'Default'`.